`external_plugins/` is the directory in Anthropic's Claude for Legal repository that holds partner-built plugins, which are maintained by their vendors. It includes `cocounsel-legal` from Thomson Reuters, a plugin that provides Westlaw Deep Research via the CoCounsel Legal MCP (MCP stands for Model Context Protocol). The layout is:

```
external_plugins/         # partner-built plugins maintained by their vendors
  cocounsel-legal/        # Thomson Reuters — Westlaw Deep Research via the CoCounsel Legal MCP
```